**Shouldn't an import copy everything about a skill or a credential?**

*My understanding was that importing pulls the complete object into Terraform. Does that hold for Anthropic skills, vault credentials and deployments?*

It doesn't hold for two kinds of content. The Anthropic Terraform provider can import those resources, but it can't import the secrets or the skill files inside them, so you add both to the generated configuration yourself.

Secrets belong in write-only arguments, which you can recognize because their names end in `_wo`. They go in the write-only arguments of vault credentials and of a deployment's GitHub repository.

Skill files belong in the `file` blocks of each skill.

Make these additions in `generated.tf`, check them with `terraform plan`, and then run `terraform apply` to finish the import.